`agent.custom_tool_use` is the Claude Managed Agents (beta) event that tells your client the agent has called a custom tool, meaning one declared on the agent with `"type": "custom"`. The function behind that tool still executes in your own process. Unlike the Claude Agent SDK, which dispatches `@tool` functions automatically, Managed Agents leaves the dispatch to you: read the event, run the function, and explicitly reply with a `user.custom_tool_result` event.